**Q: To save context, can I defer just the rarely used browser members and load the common ones up front?**

No. Under tool search, a client toolset such as `browser_toolset_20260801` or `computer_toolset_20260801` loads and expands as one definition, so deferral covers all enabled members or none. `defer_loading` keeps a tool out of the initial system prompt until tool search surfaces it. On a toolset you set it per member inside `configs`, and every enabled member needs the same value. The Claude API returns an `invalid_request_error` if the values differ or if `defer_loading` sits on the entry itself.

When every enabled member defers, declare a tool search tool, such as `tool_search_tool_regex_20251119`, in the same request and don't defer it. Only a non-deferred tool search tool can surface the toolset.